**I keep getting texts with shortened links and calls from numbers I don't know. My guess is the Malwarebytes plugin for Claude is more of a cleanup thing for after I've already clicked. Right?**

That's mistaken. Its Claude marketplace listing presents the Malwarebytes plugin as something you use before you click, call or reply. According to the listing, it returns instant scam verdicts, details about who owns a domain, and risk levels. The cases it names are close to yours: unknown callers, shortened URLs and suspicious messages. So for a text with a shortened link, the intended use is to check it through the plugin first, and for an unfamiliar number, to check it before calling back.